**I assumed the wizard's defaults were the recommended setup. Was I wrong about the Entra token version?**

*I clicked through the Microsoft Entra tile of the Connect workload wizard in the Claude Console without changing anything. The Entra tokens our AKS pods get show `"ver": "2.0"`.*

That default doesn't fit your tokens. The **Token issuer** selector starts on v1, a setting meant for tenants whose existing app registrations emit v1.0 tokens. When your Entra tokens are v2.0, choose **v2.0 (login.microsoftonline.com)** in that selector.

The choice matters because the registered `issuer_url` must match the token's `iss` claim exactly. A v2.0 token carries `https://login.microsoftonline.com/<TENANT_ID>/v2.0`, while a v1.0 token carries `https://sts.windows.net/<TENANT_ID>/`. Decoding a sample token and reading `ver` tells you which option applies.